After the code `const x = await`, a well-trained language model rates `fetch` as very likely and `banana` as close to impossible. Those ratings are part of a full set: the model computes a probability for each token in its vocabulary, then chooses from the top. The numbers are produced by passing the input through a long chain of matrix multiplications. The billions of values in those large matrices, as Lydia Hallie's July 7, 2026 claude.com article on Claude Code explains, are the model's weights, or parameters.